**Can I sort Prospector companies in Common Room by engagement score?**

That isn't possible for `ProspectorCompany` records, according to the prospect skill in the Common Room plugin. This object type covers companies that are not yet in Common Room, and it has no signals, scores or activity. Its filters and fields are firmographic and technographic only: industry, size, geography, funding, revenue and tech stack.

The skill uses `ProspectorCompany` for net-new lists, territory planning and top-of-funnel expansion. A request for companies of a certain size and industry in a given region fits it well. Filtering by score or signal requires the other object type, `Organization`, which covers companies already in the workspace.